**Decision guide: which Claude Code activity type answers the question?**

The Compliance API lists activities at `GET /v1/compliance/activities`, and its `activity_types[]` query parameter filters them by type. Start from what you want to learn.

**A session's place in a self-hosted runner pool's queue changed.** Choose `claude_code_runner_pool_session_queue_updated`. It records an admin's intervention: moving the session onto a different runner, dismissing it from the queue, or re-admitting it for another runner provisioning attempt. Read `action`, which is `"requeued"`, `"dismissed"`, `"provisioning_retried"` or `"unspecified"`.

**A runner pool has different settings or a new name.** Choose `claude_code_runner_pool_updated`. The pool is in `runner_pool_id`, and `display_name` holds its name after the update. Expect `previous_display_name` to be missing if the name stayed the same or the old value was unavailable.

**Security scanning was switched on or off for a whole organization.** Choose `claude_code_security_center_config_updated`, which tracks Claude Code Security Center. The boolean `enabled` gives the state now in effect, and the optional `environment_id` points to the environment used for security scanning.

**Scans already running were stopped.** Choose `claude_code_security_scan_cancelled`. It records in-flight Claude Code Security scans being cancelled for one project, with that project's tagged ID in `scan_project_id` and a number in `scans_cancelled`.

**One scan project changed state.** Choose `claude_code_security_scan_project_updated`. It is recorded when a project is created, archived, unarchived or migrated to a new product experience, and when a user changes its settings, lifts a billing pause on it, or pauses or unpauses its scheduled scanning.

When scanning seems to have stopped, check the last three types separately, since an organization-level disable, a cancellation of in-flight scans and a paused schedule are different activities.